`share-survey`, included in Jotform's Survey Builder plugin for Claude, shares the checked respondent link for a survey or manages survey collection, including publication. It is also where publishing or closing a survey takes place. The neighbouring `edit-survey` changes questions, order or design and points to `share-survey` for those two actions.